**Q: What's the right way to stop an agent from delegating or starting workflow runs, and will it stay stopped through later updates?**

Disable the settings explicitly. For a Claude Managed Agents (beta) agent on the `multiagent_20261001` type, send `{"type": "disabled"}` for `workflows` (dynamic workflows), for `subagents` (delegation), or for both:

```json
{
  "multiagent": {
    "type": "multiagent_20261001",
    "workflows": { "type": "disabled" },
    "subagents": { "type": "disabled" }
  }
}
```

A disabled setting remains off until an update turns it back on, and updates that leave it out keep the stored value. Watch out for `null`: it resets a setting to its default, and the default for both `workflows` and `subagents` is enabled, so sending `null` switches the feature on. Sessions that already exist aren't affected by the change.